**Why a server's skills are missing when nobody changed anything**

Samuel, a new hire on an Enterprise plan, signs in to claude.ai with `/login` in Claude Code v2.1.350 and adds an MCP server that offers skills. Its tools work, but the skills don't. His administrator confirms that no policy mentions them.

This is the default of the managed setting `disableDirectMcpSkills`, which governs skills from MCP servers other than claude.ai connectors. While it is unset, these skills are off on cloud providers and for Team and Enterprise members who sign in to claude.ai with `/login`. Other sign-ins have their own MCP skill availability rules.

The default changes on January 21, 2027, when MCP skills turn on by default for Team and Enterprise plans. To allow them sooner in an eligible organization, the administrator can set the key to `false`, but only for trusted servers, because Anthropic doesn't scan these skills.